**On Claude Opus 4.8 I run without thinking and force a specific tool for extraction. Same approach on Claude Opus 5.6?**

Neither habit transfers. Coming from Claude Opus 5, Claude Opus 4.8 or Claude Opus 4.7, these are among the changes in Claude Opus 5.6:

- Thinking is always on and cannot be disabled. Omit `thinking` or set its type to `"adaptive"`, and lower the effort level if you want less of it.
- A tool call cannot be forced. Use the `tool_choice` type `auto` or `none`, and ask for the call in the prompt.
- The default effort is lower than on your current model.

On price, Claude Opus 5.6 is cheaper per token than all three of those models.